**Q: Purchasing side, M3: which calls for POs, receipts and vendors in Claude for Manufacturing?**

The Claude for Manufacturing plugin uses five Infor M3 calls across those three record types, each matched to an Oracle NetSuite record:

| What is read | Infor M3 call | NetSuite |
|---|---|---|
| Purchase orders | `PPS200MI_SearchHead`, `PPS200MI_LstLine` | `purchaseorder` |
| Receipts | `PPS200MI_LstReceiptsByPO` | `itemreceipt` |
| Suppliers | `CRS620MI_SearchSupplier`, `PPS115MI_LstAltSupplier` | `vendor` |

Purchase order fields include `PurchasePrice`, `OrderedQuantity`, `ReceivedQuantity` and `RejectedQuantity`. Receipts supply `ReceivingNumber`, `TransactionDate` and `ReportedQuantity`. Supplier reads use `SupplierNumber`, `SupplierName`, `Status` and `Country`.